Two messages reach Ingrid, a platform admin, on the first day of her pilot. One developer can't find a model he picked last week. Another is asked to sign in to Google Cloud although her laptop already has cloud credentials.

Both come from the **Connection** page of the Enterprise Admin Console, which Claude Code follows for developers signed in to the organization.

The **Model list** field explains the first message: developers can pick only the models on the list, so Ingrid checks that it includes the ones they need.

The **Credential kind** field explains the second. If Claude Desktop signs users in to Google Cloud or Microsoft Foundry, Claude Code requires the same sign-in in place of the developer's own cloud credentials. This depends on the Claude Code version and on the sign-in flow, so Ingrid prepares in-app sign-in to the cloud provider before more developers update.